Before running a command during a certificate option change on an MCP tunnel in Claude Enterprise, ask which install it is for. Setting up the replacement happens under the new name you chose and in a fresh directory, which protects the older install's files from being overwritten. Taking down the older install happens under the name and in the directory that it already has. Each install keeps its own install name and its own directory.